Marcus, a systems programmer, keeps very long Claude Code sessions and uses the `CLAUDE_CODE_TRANSCRIPT_LOCAL_GC` environment variable, which rewrites transcript files to free space. After an update he noticed that one large transcript file had been left untouched and suspected the variable had stopped working.

A threshold explains it. Claude Code 2.1.296, released October 9, 2026, improved `CLAUDE_CODE_TRANSCRIPT_LOCAL_GC` so that a large transcript file is no longer rewritten when the rewrite would free under 10% of it.

Take a 500 MB transcript as an example. Ten percent is 50 MB, so a rewrite that would free only 20 MB is skipped and the file stays as it is. On 2.1.296 or later, an unchanged large transcript can simply mean that too little of it could be freed.